Custom slash commands in Claude Code, Anthropic's agentic coding tool for the terminal, gained three capabilities in version 1.0.30. From that release, a custom command could run bash output, could @-mention files (refer to them with the `@` character), and could enable thinking through the use of thinking keywords.